A procurement team built an agent that compares prices on three supplier websites. The developer assumed the Anthropic SDK would screen the addresses Claude tries to open, and is about to move from a disposable test browser to a real one.

That assumption is wrong. In the browser toolset of the Python and TypeScript SDKs (beta), the SDK runs the checks that you configure. One of them is the URL policy, a check applied to `navigate` calls. With no URL policy written, the SDK checks no URL at all.

So the developer should write a URL policy before pointing the driver, which is the class that operates the browser, at anything other than a throwaway browser. If a provider hosts the browser, Anthropic's guidance on remote and hosted browsers applies as well. The other step required at this stage is a browser profile free of accounts that Claude shouldn't have.